Two `POST` requests with empty bodies, each carrying a test token, arrive at a gateway when an admin tests it from the Claude Tag console. A redirect in response isn't followed, and the admin may wait as long as a minute. This is the gateway connection check of Federated agent access, which targets only a pathless HTTPS host. Repeating it rapidly leads to a refusal that states the waiting time.